**Q: So I opened `/permissions` in Claude Code in a tiny terminal pane, went hunting for the review tab, found something with a different name, and then it wouldn't let me approve a call. What's going on?**

You've met two changes from Claude Code 2.1.314. First, the review tab in `/permissions` is now called Recently blocked, and its footer says what Esc will do with marked rows. Second, Recently blocked refuses to approve a call that you can't read in full. That includes a call the terminal is too short to show, which fits your small pane. The whole call has to be readable before the tab accepts your approval, so give the terminal enough height to display it.